Update Google-Managed Data Controls is a beta endpoint of the Claude API, called as `POST /v1/user_profiles/{user_profile_id}/providers/google/data_controls`. It changes the encryption key and storage bucket settings that a user profile has for Claude on Google Cloud's Agent Platform. A call can turn a control on, turn it off, or change the key or bucket assigned to a region. The path parameter `user_profile_id` is a string holding the ID of the user profile to update, and such IDs begin with `uprof_`.